# Questions from a Claude Code administrator with a mixed fleet

**Our developers use WSL. Can they pick up the policy we deploy on Windows?**
Yes, through `wslInheritsWindowsSettings`. Set it in the HKLM registry or in a file under `C:\Program Files\ClaudeCode`, and Claude Code on WSL reads the managed settings (your organization's deployed policy) from the Windows side. The key is managed-only, so a user or project settings file can't turn it on.

**We have more than one managed source. Which key decides how they interact?**
`managedSourcesBehavior` does. It determines whether Claude Code applies a single managed source or composes every one of them.

**What about settings passed in by a host?**
That question belongs to `parentSettingsBehavior`, which controls whether host-supplied parent settings merge under the managed policy.

**Can a program produce the policy?**
`policyHelper` is an executable that computes managed settings at startup. Like the two keys above, it is read only from a managed source.

**Is there a key to block cloud sessions on one laptop?**
No. Cloud sessions have no per-device managed settings key. On Team and Enterprise plans, an Owner enables or disables them for the entire organization at https://claude.ai/admin-settings/claude-code.

**And Remote Control?**
An Owner on those plans controls it organization-wide on that same Claude Code admin settings page. Unlike cloud sessions, Remote Control can also be switched off on an individual device with the `disableRemoteControl` setting.